**Using Claude Code in VS Code. Is there a keyboard way to rewind? Also, my spinner just went red. What does that mean?**

Both came to the VS Code extension in Claude Code 2.1.83 (March 25, 2026). For rewinding, the release added a keyboard-navigable rewind picker. You open it by pressing Esc twice or by entering `/rewind`.

The red spinner is a status signal from the same version. The spinner was changed to turn red and show "Not responding" when the backend hasn't responded for 60 seconds. The release listed both items specifically for VS Code.